**`session.error` from the second configuration check**

`session.error` is the event that a Claude Managed Agents (beta) session emits when a web tool setting that the API accepted earlier is no longer valid. Settings for `web_search` and `web_fetch` are validated when an agent is created or updated, and when a session that supplies `tools` is created or updated. The session then checks the configuration again when it first initializes the tool. A failure at that point produces the event, after which the session returns to `idle` and does not retry.